**Making Claude's results consistent**

Consistent, high-quality output from Claude is easier to obtain when the prompt sets a clear framework and does not leave the result to chance. That framework can describe what the answer should look like, lay out how Claude should reach it, or do both at once. In the Claude with Amazon Bedrock course on Claude Academy, the first option is named quality guidelines and the second is named process steps.